Brand voice matching with Claude on Claude.ai works from examples. Upload 2-3 pieces that represent the desired style, and Claude learns the voice from them and applies it consistently, mirroring their tone, structure and phrasing patterns. Past emails that performed well are one suitable kind of sample. A request could say: "I'm uploading three emails from last quarter that performed well. Compare my draft to these and revise to match our actual voice."